Hana's team runs a cloud scheduled task every hour on their own Claude Code runners, and she has been restarting runners by hand to clear finished sessions that hog them.

Claude Code self-hosted runners (public beta on Team and Enterprise plans) can do this on their own. She starts every runner with `--release-idle-session-min` and a number of minutes:

```bash
--release-idle-session-min 30
```

The runner then releases any session that stays idle that long, whether a scheduled task or a person started it, unless the session is held for processes it left running. Hana chooses a value longer than the pauses people take mid-task, and short enough that each scheduled run is released before the next one starts. Thirty minutes fits her hourly task. A released session loses work it hadn't pushed.